Before approving a new prospecting tool, a revenue operations analyst at a manufacturing supplier needs to know how large its pool of people and businesses is. His sales team sells into niche industries, and a small database would leave their lists thin.

For Unify, a plugin that connects to Claude to find, enrich, and sequence prospects, the Claude marketplace listing gives three figures. It says Unify searches 1.1B+ people and 65M+ companies across 40+ data providers. That is more than 1.1 billion people and more than 65 million companies, drawn from over forty providers.

These numbers are the listing's own claim, and the analyst records them that way in his evaluation. They describe overall size, and the listing does not break them down by industry, so coverage of his niche markets is something he still has to check.